Before recommending a coaching tool to the sales floor, a training coordinator has two questions. Will an account rep suddenly see information about coworkers that was hidden before? And what happens to the things people type while asking for advice?

The Claude marketplace listing for the Cloverleaf plugin answers both. According to the listing, everything is permission-scoped, meaning that Claude only surfaces people and insights the user is already allowed to see in Cloverleaf. A rep who connects a Cloverleaf account therefore gets results bounded by that rep's existing Cloverleaf permissions. On the second question, the listing states that no conversation content is stored. The coordinator can report both points to the sales team as statements from Cloverleaf's listing.